An IT administrator is about to roll out new legal software to his company's lawyers. Before he clicks deploy, he wants to know whose terms he is accepting and who stands behind the feature descriptions he read.

For Legora, the Claude Marketplace listing spells this out. By purchasing, deploying, accessing, or using the product, a customer agrees to comply with the provider's terms of service, plus the terms of any applicable open source software licenses bundled with the product. Deploying alone counts, so his rollout is covered. The listing also says providers are responsible for their product descriptions and product content, and that "Anthropic does not warrant provider content is accurate, complete, or error-free." He should therefore read Legora's terms and treat the feature descriptions as Legora's statements.